**Q: I flipped Allow local MCP servers back on in the Enterprise Admin Console and told the team they could use their own servers again. They say most still won't start in Claude Code. Shouldn't the switch win?**

No, the switch doesn't override the JSON on the console's **Claude Code** page. If you added an `allowedMcpServers` list there while the switch was off, that JSON still applies after you turn the switch on, and local MCP servers that aren't on the list stay stopped.

Open the **Claude Code** page and look at the list. To let another local server run while the list is in place, add it as a `serverCommand` entry with its exact command and arguments.